**Finding plugins taken off a Claude Code agent proxy profile**

An update that drops plugins from a Claude Code agent proxy profile shows up in the Compliance API feed (`GET /v1/compliance/activities`) as `ccr_agent_proxy_profile_updated`. The dropped plugins come back in sorted order, capped at 100 entries. An empty list does not prove that nothing was removed: organizations on customer-managed encryption keys may get one, as may organizations whose use of such keys is not known. Additions follow identical rules in `plugin_ids_added`, while the optional array holding the removals is named `plugin_ids_removed`.